"The Crisis Mindset" is one of the key concepts in the Adversity Response Planning skill of Anthropic's Bio-Research plugin. It contrasts two ways in which a researcher can react when a project runs into serious trouble. The skill labels "This is a disaster that delays me" as the wrong attitude. It labels "This is the crisis I've been waiting for—don't waste it" as the right one.